**Working out an overage for sandbox time**

Fifty hours of one container's time beyond an organization's free monthly usage on the Claude API cost $2.50, because the rate is $0.05 USD per hour, per container. An organization that stays within its first 1,550 hours in a month pays nothing for that time. Both numbers describe the code execution tool when it is billed by execution time, meaning without `web_search_20260209`, `web_fetch_20260209` or later in the request.